Owen runs fundraising for a mid-size theater company, and his spreadsheet looks tidy: three gifts at $100K, then rows of smaller ones beneath. Every column adds up, yet he cannot tell whether the plan is achievable.

His spreadsheet hides the prospect math, meaning how many qualified prospects must stand behind each gift. Closing three gifts at the $100K level takes nine to twelve qualified prospects at that level, and most mid-size organizations have four or five. That gap is the actual feasibility question.

In the Claude app, Owen can type his campaign goal and ask for a gift pyramid, a tiered breakdown from the largest gift down, with the qualified prospects he would realistically need per tier. Claude draws it inline with the prospect math visible at every tier, and clicking a tier names the gap against a typical organization of his size.